**Want my Claude Managed Agents reviewer without web fetch or search. How, and where do permissions sit?**

Disable both web tools in the `configs` of the `agent_toolset_20260401` entry, inside `tools` on `POST /v1/agents` (beta `managed-agents-2026-04-01`):

```json
{
  "type": "agent_toolset_20260401",
  "default_config": { "permission_policy": { "type": "auto" } },
  "configs": [
    { "name": "web_fetch", "enabled": false },
    { "name": "web_search", "enabled": false }
  ]
}
```

Set `enabled` to true on either one only when the job needs the web; a general-purpose or open-ended job keeps them off. For this toolset the permission policy is nested under `default_config`. A `custom` tool in the same array is different: `"permission_policy": { "type": "auto" }` goes at the top level of its own entry. With `auto`, a call can pause for your approval. Answer `deny` when nobody is watching the run, and never `allow` every paused call.